A planetarium produces narration for hour-long sky shows with `claude-fable-5` and is testing `claude-mythos-5-2` as an alternative. Before building a way to carry on narration that pauses partway, its developer needs to know whether the work will survive a model switch.

It will. Resumable Messages, the beta feature that lets a resuming request continue a paused turn, supports both models. The Fable models on its list are `claude-fable-5-2`, `claude-fable-5-1` and `claude-fable-5`. The Mythos models are `claude-mythos-5-2`, `claude-mythos-5-1` and `claude-mythos-5`.

The beta header is `resumption-2026-10-08` for either family. Cost is worth rechecking at the switch, because each served request of a turn is billed and model pricing lists rates per model.